**How to search for a place to stay with the trivago MCP server**

The trivago MCP server is the hotel search service behind the Trivago listing in the Claude marketplace on claude.com. These steps follow what the listing says the server accepts and returns.

1. Add Trivago to Claude. The marketplace listing has an "Add to Claude" link, which opens in a new tab.
2. Settle on travel dates. The server searches for hotels and other accommodations by dates and location together.
3. Choose how precise the location should be. A country or a city works, and so does a specific venue, a landmark or another point of interest. A traveler attending a concert could name the venue, while someone planning a broader trip could name only the city.
4. Review the hotel options. The server tailors them to the details provided and shows prices from multiple booking sites, since trivago's metasearch compares offers across providers.
5. Look beyond the price. Photos and key accommodation details come back with the results, along with links for learning more.

Three tools make up the server, and their exact names are:

- `trivago-accommodation-radius-search`
- `trivago-accommodation-search`
- `trivago-destination-price-trends`

Two of the names refer to accommodation search, and the third refers to price trends for a destination.